### Testing for `user_profile_already_linked`

**Asked by a QA engineer:** I'm writing tests for our Claude Platform OAuth linked billing (beta) flow. At which step should I expect `user_profile_already_linked`? My guess is the pushed authorization request.

**Answer:** That step is the one place it won't appear. The pushed authorization request succeeds even when a conflicting connection exists, so there's no early detection. Cover two later points instead:

- **Redirect URI:** when the person returns to your app, the redirect carries `error=user_profile_already_linked` and your `state` value.
- **Token endpoint:** the code exchange returns the error if the conflicting connection was made after the approval.

A person can therefore approve and still have the exchange fail, so give that path its own test.